**When Claude shows no app, or several services could respond**

A request in Claude that should have opened a service's app may produce none, and a request like "Show my open tasks" may fit several connected services at once. Naming the service in the message is part of the fix in both cases. For overlap, the alternative is switching off the unwanted connectors through **+** in the message box. For a missing app, first confirm in that same menu that the connector's toggle is on, and then repeat the request. Both situations arise when using an interactive connector.